Who else still refers to the agent as it was before the repair? An administrator should ask this after changing a Claude Managed Agents agent in response to a risk detection finding. If a support triage agent has had its unneeded tools turned off, for instance, two kinds of callers need attention besides its existing sessions: coordinators and clients that pin the agent's old version. Both have to be updated.